**I assumed my Admin API key covers every organization endpoint in the Claude API. Can I use it to list federation rules?**

No. The List Federation Rules endpoint (`GET /v1/organizations/federation_rules`, in the Claude API's beta organization API) does not accept Admin API keys. It requires an OAuth access token that carries the `org:admin` scope.

You can get such a token in two ways. One is to log in and request the scope:

```bash
ant auth login --scope org:admin
```

The other is to obtain the token through a workload identity federation rule. In both cases, send the token in the `Authorization: Bearer` header, and make sure its scope is `org:admin`.